A quick HTTP 200 response, business logic processed asynchronously, and handlers made idempotent so that retries are safe: these three practices describe how a receiver should treat incoming Zoom webhooks. They are the checks under "Confirm Processing Pattern" in the Webhooks 5-Minute Preflight Runbook, a file of the partner-built Zoom plugin in Anthropic's knowledge-work-plugins repository.